**Claude Haiku 5.5, Haiku 4.5, Sonnet 4.6 and Sonnet 5 on Bedrock**

Claude Haiku 5.5 (`anthropic.claude-haiku-5-5`) and Claude Haiku 4.5 (`anthropic.claude-haiku-4-5-20251001-v1:0`) both work with the `global`, `us`, `eu`, `jp` and `au` prefixes on Amazon Bedrock's `bedrock-runtime` endpoint. Claude Sonnet 4.6 (`anthropic.claude-sonnet-4-6`) matches them. Claude Sonnet 5 (`anthropic.claude-sonnet-5`) is one short, with `jp` missing. To call any of these models, join a supported prefix to the base ID with a period, as in `eu.anthropic.claude-haiku-5-5`. AWS adds prefixes over a model's life.